A wedding-photography platform writes album captions in a background queue, and each studio pays for its own Claude usage. A job sometimes waits half a day before it runs. The developer fears that the studio's credential, which lasts at most 1 hour, will be dead by then.

With Linked billing, part of Claude Platform OAuth (a Beta Service whose behavior can change), the queue doesn't need that credential. The platform's operator service account can, by default, bill any linked customer with no customer access token. Its request names the studio's user profile and sets `bill_to: "user_profile"` in `billing_policy`.

This default is called operator-only authentication, and it keeps working after the studio's access token has expired. It suits requests that come from your own back end. It stops applying only if the app turns on **Disable operator-only tokenless authentication**.